Creating an evaluation set, adding evaluation items and deleting an evaluation item each have a matching tool name in one document plugin for Claude. Creation matches `create_evaluation_set`, addition matches `add_evaluation_items`, and removal matches `delete_evaluation_item`. These three tools belong to Extend, whose Claude marketplace listing says users can build and test reusable extractors, classifiers and workflows on real documents.